Every time Gwen, a pharmacist, wants to see what happens if she delays Social Security or spends a little less, she copies her home-made spreadsheet into a new tab and edits formulas by hand. She now has fourteen tabs and has lost track of which is which.

The interactive scenario explorer that Claude Opus 5.5 builds for a financial plan replaces that routine. After Gwen uploads her financial documents and describes her goals, the explorer lets her switch strategies on and off and watch the probability distribution of outcomes move in response. She can also change the assumptions for returns, inflation and spending. The results move meaningfully as those assumptions change, and they are modeled from her own inputs, so she should review any strategy with a fee-only financial planner or CPA before changing her plan.